**"Why isn't this just on by default?"**

In a code review for a chess-coaching app, a reviewer questions one line. The author wants past games summarized while the lesson continues, and her calls carry an extra argument the app's other calls lack.

That argument is a beta header. On Claude Platform, beta headers open access to experimental features and new model capabilities ahead of their inclusion in the standard API. Background compaction, which summarizes history in a parallel request, is in beta on select models and requires `compact-2026-09-04`. The Python SDK takes it through `betas` on `client.beta.messages.create`:

```python
response = client.beta.messages.create(
    model="claude-opus-5-6",
    max_tokens=8192,
    betas=["compact-2026-09-04"],
    messages=history,
)
```

The author passes it on ordinary turns like this one, to Claude Opus 5.6 on the Claude API, and on the summary request, which adds `compaction={"type": "summarize"}`. On Amazon Bedrock (bedrock-runtime), the beta goes in the InvokeModel request body.